CRED's engineering team faced two demands at once: faster development cycles and the high quality standards that financial services require. According to Anthropic's customer story on the Indian fintech platform, CRED needed an agentic coding solution that could streamline processes across the entire software development lifecycle. That range ran from solution discovery and design through implementation and testing.